Mapping the model ID solves one specific cause of `model is not supported` on a self-hosted Claude Managed Agents server with `inference.provider` set to `bedrock`. That cause is Amazon Bedrock listing the model under another ID, so the server doesn't find it and saving the agent fails. Mapping is not the remedy for the other cause, an unreadable model list, where you check the list permissions and `inference.list_models` or add a model entry. Restart your servers after a setting changes.